A security engineer at a logistics firm, whose developers use Claude Code daily, is asked by his manager for a record of any occasion on which someone at Anthropic opened the company's stored content. The manager wants the time, the group responsible and the reason.

Anthropic's Access Transparency feature supplies those three details. Each time Anthropic personnel read the organization's retained Messages API or Claude Code content, it adds an event named `anthropic_access` to the organization's Compliance API Activity Feed. The event shows when the access happened, which department made it, and why.

Once his organization has the feature, which eligible organizations can request, the engineer looks in the Compliance API Activity Feed for `anthropic_access` events and reports the time, department and reason from each one.